Repeating `event_deltas[]` is how one Claude Managed Agents (beta) stream connection asks for both previewable event types. The query parameter appears once with `agent.message` and once with `agent.thinking`:

```text
GET /v1/sessions/{session_id}/events/stream?event_deltas%5B%5D=agent.message&event_deltas%5B%5D=agent.thinking
```

The brackets above are percent-encoded as `%5B%5D`, which works in place of `[]`. A shell treats literal `[]` as a glob pattern, so quote the URL whenever the request is built there. The setting covers that connection alone, and any other connection must opt in separately.